**Onboarding letter: four things to learn about Claude's thinking in your first week**

Welcome to the team. Our service calls several Claude models through the Claude API, all with thinking, meaning Claude reasons before it replies. Here is what surprised me when I started.

First, one request field controls the feature, and it is named `thinking`. What a value in that field does depends on the model serving the request. Some models leave thinking off until the field is set, and a model with only extended thinking (deprecated) rejects the adaptive kind with `adaptive thinking is not supported on this model`. To find the values a model accepts, read `capabilities.thinking.types` from the Models API.

Second, the display default also changes from model to model. Many models default to `"omitted"`, which yields thinking blocks holding a signature and no text. We state our choice in each request:

```json
{
  "thinking": {
    "type": "adaptive",
    "display": "summarized"
  }
}
```

Requests that use thinking are subject to their own limits too, so review those for a model before adding it.

Third, reasoning comes back as either a `thinking` block or a `redacted_thinking` block, and our code returns both kinds in later requests. Each assistant turn goes back exactly as received. Editing a thinking block, reordering it, or dropping it from a run of blocks produces a 400 error, and that applies to any assistant turn even though the error text says `latest`.

Fourth, sending blocks back and keeping them are separate jobs. We do the sending. The model in use determines which thinking blocks from earlier turns are kept, and Claude models differ on this, so a retention result measured on one model tells you nothing certain about another.